# Troubleshooting srt-proxy: symptoms and causes

This guide covers failures of `srt-proxy`, the Anthropic Sandbox Runtime HTTP proxy that forwards only what an external process called the decider allows. Most entries concern `--parent-proxy`, the flag that tunnels allowed requests through another proxy (the parent).

| Symptom | Cause | What to do |
| --- | --- | --- |
| The proxy does not start with `--parent-proxy`. | `--ca-fd` is missing, which would leave every request refused. | Supply the CA through `--ca-fd`. |
| The proxy refuses to start on Bun with `--parent-proxy`, exit code 2. | The flag requires Bun 1.4.4 or later. | Upgrade Bun. For a compiled executable, the version that counts is the Bun that built it. |
| A warning appears on stderr at start and requests get 502. | The parent's token file is bad. | Put a token in the file. The 502s last until it holds one, and the file can't be a pipe. |
| A request fails while the token is being renewed. | The file is read for every tunnel, and this request read it half-written. | Rename a new file over the old one. |
| A request gets 502 although its tunnel opened. | The host took over 30 seconds for the TLS handshake. | Look at the destination host. |
| The response quotes the parent's status line. | The parent refused. | Read the quote, which appears in the response's own status line and in its body. |
| The client gets 403 with `X-Deny-Reason: plaintext_header_set`. | An allow verdict set headers on a plain-HTTP request. | Allow the request without sets, or start with `--plaintext-header-set`. |

In the last case nothing was sent upstream. The refusal keeps credentials out of cleartext and stops a request from leaving without a header that its allow relied on.

The parent's token is never passed to the destination. Only the parent receives it, in `Proxy-Authorization: Bearer`.